**Our system prompt ends with a line naming whichever model answered last. Harmless metadata, right?**

Not for Claude Fable 5.1 on the Claude API. That line, like a fallback banner left in `system` after a switch, means the changed text reaches Fable 5.1 together with thinking blocks minted under the old text. The prefix check, which requires the conversation before a block to be unchanged, then fails with `system_rerendered`, or with `tool_set_changed` or `tool_schema_changed` if the tool list was re-rendered. Expect the break on the first Claude Fable 5.1 turn after the change. If you downgraded, the older model's turn in between reports only the model drop, which makes the cause easy to miss. Put changing notes in an appended `role: "system"` message.